# How to Modernize Old Code With Claude Code

This procedure follows Claude Code's refactoring recipe. Recipes are prompt patterns for everyday tasks, including code exploration, debugging, refactoring, test writing and PR creation. You can use them in any Claude Code surface, and you should reword them for your project, for instance by replacing `utils.js` below with your own file.

1. **Identify the legacy code.**

   ```text
   find deprecated API usage in our codebase
   ```

2. **Get recommendations before anything changes.**

   ```text
   suggest how to refactor utils.js to use modern JavaScript features
   ```

   You can also ask Claude to explain what benefits the modern approach brings.

3. **Apply the changes safely.**

   ```text
   refactor utils.js to use ES2024 features while maintaining the same behavior
   ```

   If your situation calls for backward compatibility, request in the prompt that the changes maintain it.

4. **Verify the result.**

   ```text
   run tests for the refactored code
   ```

## Keep each round small

Refactoring with Claude Code should proceed in small, testable increments. For a job that touches many files, that can mean running the steps on one piece, confirming that the tests pass, and then moving to the next piece.

## Strengthen the tests that step 4 relies on

The final step checks whatever your tests cover. To improve that coverage, ask Claude to identify edge cases you might have missed. Claude Code can analyze your code paths and propose tests for three kinds of situation that are often overlooked: error conditions, boundary values and unexpected inputs.